Why keep sandboxes down after swapping in a restored database for self-hosted Claude Managed Agents? The restored records reflect the moment of the backup and need correcting before the sandboxes come back. For that reason you bring up only the server of the old release (the release that produced the backup) and leave its sandboxes for a later step. Check the version number before typing commands: releases before 0.16.0 used earlier service and command names, which you must use from the server start through the remaining steps.